**I'm parsing the Claude federation rules list myself and expected a bare JSON array. What's the actual shape, and do I send page numbers to go further?**

The Workload Identity Federation rules list in the Admin API returns an object that holds one page of rules plus a cursor:

```json
{
  "data": [{ "id": "fdrl_...", "name": "gha-deploy", "...": "..." }],
  "next_page": "..."
}
```

Read the rules from `data`. To advance, don't count pages: copy the `next_page` value from the response you just received and send it as the `page` query parameter on the following request. The two names differ, so `next_page` is what comes back and `page` is what you send. Anthropic's SDK iterators and the `ant` CLI fetch later pages for you.